**Q: The response to my Claude Tag credential update has two IDs in it, one `apc_` and one `capp_`. Which is which?**

In the object returned by Update Bundle Credential, a beta Claude API endpoint, `id` identifies the credential and starts with `apc_`, while `bundle_id` identifies the Bundle that holds it and starts with `capp_`. The `type` field is `"bundle_credential"`. An excerpt from Anthropic's example response:

```json
{
  "id": "apc_01SvpyRQK3nN6eH9uhRA7n1q",
  "bundle_id": "capp_011CZkZjLP1cWxj5EtMmdgbq",
  "type": "bundle_credential"
}
```

These prefixes match the path parameters of the request: `bundle_id` takes the `capp_` value and `credential_id` takes the `apc_` value in `/v1/organizations/claude_tag/bundles/{bundle_id}/credentials/{credential_id}`. The credential keeps its identifier through an update.